**Moving a Claude Code session to the background when transcript writes are failing**

If Claude Code has been unable to write a session's transcript fully to disk, the session cannot be sent to the background yet. Protect the conversation first by running `/export`, which keeps a copy. Next, repair whatever is making the transcript writes fail. After that, `/compact` saves a summary of the conversation, and the move can go ahead. The error that calls for this sequence reads `Can't move to the background. This session isn't fully saved to disk`.